**Timeline: a launch-your-agent build from interview to close**

`launch-your-agent` is a Claude Code skill that takes a technical founder from an idea to a working agent on Claude Managed Agents. Several decisions in the CLAUDE.md file of the anthropics/launch-your-agent repository apply at particular moments of that sequence.

**Interview.** The skill shows example agents to start the conversation. Under its sourcing rule, the interview menu may contain only officially grounded examples. Ideas that the project came up with itself are held in §5 of the examples bank (`examples-bank.md`), called the other-ideas backlog.

**Scoping v0.** The first version is defined here. A generated interface, meaning graphical output, a results viewer over the Files/Sessions API, or a way to interact with the agent, is never included by default at this stage.

**Launch, eval and iteration.** The agent is launched, graded and refined.

**Phase 4.** A scheduled deployment becomes the finale only if the use case really recurs. One-off and event-driven agents are not to be scheduled merely to supply an ending. Where a schedule fits, the skill uses the native mechanism: `POST /v1/deployments` with cron plus timezone, followed by a manual `/run` test, with `-X POST` written out explicitly.

**Close.** The agent's HTML overview page acts as the closing interface. It is opened again in the browser and now holds the run log, verdicts, schedule and Console links. Tailored extensions are suggested at the wrap-up, and a generated interface in whatever form suits the need is a standard one to offer.